**Q: We've got a big stack of donor thank-yous to get out. Has Anthropic shown Claude doing that kind of job from a donor list?**

It has, in the Claude Academy tutorial "Claude for nonprofits in action: AI policy." A development associate has thank-you letters to write, and Claude drafts an individual letter for each donor on the list she shares. Note what comes before the drafting: she asks "Can I put our donor list into Claude?" and Claude checks her organization's own AI use policy and tells her what it says. She shares the list, and connects her tools, after that policy check, and the letters come last.